Musa Arslan administers identity for a mid-sized company. A vendor tells him its AI client "supports MCP authorization", and he concludes that nightly jobs can therefore sign in without a person present and that access can be controlled from the company's identity provider.

Those two needs map to Model Context Protocol auth extensions: OAuth Client Credentials handles machine-to-machine auth without interactive user login, and Enterprise-Managed Authorization provides centralized access control through an enterprise IdP. Support for them is tracked separately from the core MCP authorization features, so the vendor's statement does not settle the question. For the latest implementation status, Musa should check each extension's specification and the `ext-auth` repository at github.com/modelcontextprotocol/ext-auth. Both are opt-in, like every MCP extension: client and server must each declare support.